Finding a case in search results, or seeing its citation relationships, does not show that the case is controlling, that it is current, or that it is sufficient for a legal proposition. The same holds for any other authority a search returns, and legal research calls for professional review. Paxton attaches this caution to Paxton Legal Research, its Claude marketplace connector for researching U.S. law.